How many Claude Tag agents, each being Claude's identity in a Slack channel, should a Google Cloud workload identity pool admit? For the tightest control, list them: `assertion.sub == "<full subject>"` for one, or one such comparison each, joined by CEL's or operator. At a minimum, restrict the pool to your own organization:

```text
assertion.sub.startsWith("wimse://identity.anthropic.com/org/<your organization ID>/agent/")
```

That lets all of your agents into the pool, though you can still narrow access by granting IAM roles just to particular agents' `principal://` members. Either expression goes in the provider's attribute condition.